An administrator creates a key in the company's key management service, tries to attach it to a Claude workspace as a customer-managed encryption key (CMEK), and is refused because the workspace keeps no inference data. Anthropic attaches these keys only where data is retained. The administrator has to move the workspace to **Standard data retention** before making another attempt. The arrangement behind the refusal is the organization's use of legacy zero data retention, which Anthropic abbreviates as Legacy ZDR.